A developer named Tomás volunteers for a hiking club. The club wants its trail map in a browser, on members' iPhones and on their Android phones, with a look that suits the club. He would like one aid that covers all three platforms, and he may later add an AI agent that answers questions about routes.

The Mapbox plugin in the Claude marketplace matches that list. Its description says that it includes geospatial tools, style management, and patterns for web, iOS, Android, and AI agent frameworks. For Tomás, the geospatial tools concern the location side of the work, and style management bears on his question about appearance. The patterns cover each of his three platforms, along with the agent frameworks he might use later.

Mapbox makes the plugin, which consists of Mapbox skills and MCP servers for building location-aware applications with AI. Tomás can open its listing at https://claude.com/marketplace/plugins/mapbox.